If Anthropic's Python orchestration mode example for the Claude API, which fans tasks out to parallel subagents, stops after a single turn and allows just 2 subtasks, check the environment. Those reduced limits replace the normal 30 main turns, 15 subagent turns and 200 subtasks whenever one variable has a value. The switch serves an automated harness that validates compilation and quick completion without the full orchestration, so real runs should not set it:

```python
DOC_TEST_MODE = bool(os.environ.get("DOC_TEST_MODE"))
```